**Q: Custom status line in Claude Code: any way to show effort and whether thinking is on?**

Yes, on version 2.1.119 or later. A Claude Code status line receives JSON on stdin, and the 2.1.119 release of April 23, 2026 added two fields to that JSON:

- `effort.level`, for the effort level
- `thinking.enabled`, for whether thinking is enabled

Have your status line read those two fields from the JSON on standard input and display them alongside whatever else it prints. Earlier releases didn't include them, so if the fields are missing from your input, run `claude --version` to check which release is installed.